**Finish setup** appears beside a registered bucket on the Claude Console's Data retention page, and it leads to the setup file for customer-owned storage on Amazon S3 in Enterprise Frontier Safeguards (beta). It is the route to use after registering the bucket through the Admin API. An Organization Admin opens that page, selects **Organization** at the top, clicks **Finish setup**, and stops at **Create in AWS**, where the Console provides the file and commands with your values filled in. Creating the resources by another method is allowed, provided they match the file.